**The scope and strength of `output_config.task_budget`**

`output_config.task_budget` sets a task budget in a Claude Messages API request. Three properties describe it. Its unit is tokens. Its scope is a full agentic loop, so the budget covers the entire run of an agent's work on a task. Its strength is advisory. The parameter is written as `task_budget` nested within `output_config`, and the feature that it controls is called task budgets.